An engineer on a data-analysis notebook assistant sees a puzzling 400. The chat ran on Claude Fable 5.1, fell back for one turn to an older model unable to read its reasoning, and then returned. The failing request only appends a message, and the fallback turn succeeded, so nothing recent looks guilty.

The likely culprit is an edit made at the fallback. With preserved thinking on the Claude API, the prefix check verifies that the conversation before a replayed `thinking` block has not changed. Blocks the older model cannot read are dropped before that check, so the edit went unreported there. It remains in the history and surfaces on the next Claude Fable 5.1 turn as an ordinary prefix break. With `prefix_mismatch_behavior` at `"error"` the break is a 400, and at `"drop_block"` it is reported as `prefix_binding_mismatch`.

The engineer should inspect what the fallback code changed and remove that edit.